**Q: We already use `reg-gap-analysis` from the privacy-legal plugin. Am I right that regulatory-legal is meant to go alongside it?**

Yes. Anthropic's README for regulatory-legal, in the claude-for-legal repository, calls the plugin the automated version of privacy-legal's `reg-gap-analysis` and suggests pairing the two: regulatory-legal does the watching, and `reg-gap-analysis` does the deep dive. The README names materiality filtering as the value of regulatory-legal. Its reasoning is that everything is "technically a regulatory change," so the plugin learns what actually matters to you.